**Authentication history: three things it reports**

Authentication history is a Claude Console page for Workload Identity Federation, located at https://platform.claude.com/keys/workload-identity?tab=history. For recent token exchange attempts it shows the issuer and federation rule that Anthropic evaluated, the JWT claims that it inspected, and the validation step that failed. Open it first when an exchange is denied. What it shows usually makes manual checks of the JWT unnecessary.